The maintainer of an open-source Python library wrote a small C# command-line helper that asks Claude about the code. After the first answer, she wants to ask a second question and also introduce a style rule, and wonders whether each kind of entry needs its own collection.

One `List<MessageParam>` is enough in the Anthropic C# SDK: it holds `UserMessageParam`, `AssistantMessageParam` and `SystemMessageParam` entries. Add the assistant's reply first, the new user message second, and the system message third, since it has to come right after a user message. Keep `System` unchanged on the next call. The beta path uses `BetaSystemMessageParam`.

```csharp
List<MessageParam> messages = [new UserMessageParam { Content = "Review process() in utils.py." }];
var first = await client.Messages.Create(new MessageCreateParams
{
    Model = "claude-opus-5-6", MaxTokens = 1024, System = "You are a code reviewer.", Messages = messages,
});

messages.Add(new AssistantMessageParam { Content = first.Content.Select(b => new ContentBlockParam(b.Json)).ToList() });
messages.Add(new UserMessageParam { Content = "Now review the calling code." });
messages.Add(new SystemMessageParam { Content = "From now on, include type annotations." });
```